"Can our coding assistant run without prompts being stored?" asked a developer at a drone-firmware company about Claude Code. Two colleagues gave conflicting instructions, and each was describing a real route.

Claude Code is eligible for zero data retention (ZDR), meaning prompts and responses are not stored at rest after the response returns, apart from legal or misuse-prevention needs. Eligibility comes through two separate offerings, and the way Claude Code is accessed decides which one matters:

- **Pay-as-you-go API keys from a Commercial organization:** coverage comes from that organization's Legacy ZDR arrangement for the Claude API.
- **Claude Enterprise:** coverage comes from ZDR for Claude Code on Claude Enterprise, once Anthropic has enabled it for the organization.

The developer should first identify the team's access method, then confirm that the matching offering is in place. With metrics logging enabled in Claude Code, productivity data such as usage statistics is exempt and may be retained.